**The `page` argument and `.data` in Python session listings**

`page` is the argument of `client.beta.sessions.list` that selects which page of Claude Managed Agents (beta) sessions the Python SDK fetches. It takes the `next_page` or `prev_page` cursor of a page object already returned. The sessions themselves are in `.data`. When only forward movement is needed, the page object can be iterated directly.

```python
first_page = client.beta.sessions.list(limit=1, agent_id=agent.id)
second_page = client.beta.sessions.list(
    limit=1, agent_id=agent.id, page=first_page.next_page
)
previous_page = client.beta.sessions.list(
    limit=1, agent_id=agent.id, page=second_page.prev_page
)
```